Reaching for his everyday Claude login, the developer of a board-game collection tracker gets ready to try the new-member path. That email address already owns an account on his staging server, and his browser is logged in there too.

Neither condition suits a test of connector sign-up with Claude, part of the beta for signing in with Claude. Prepare these first:

- Your changes, deployed to your test server.
- A browser that isn't logged in to your product.
- A Claude account whose email address has no account on the test server.
- That same Claude account on the test app's **Test users** list.

The logged-out browser matters because an authorization server can send a logged-in person directly to its permission screen. The unused address matters because the server looks for an existing account by `sub` and then email before creating one.